**Can outside contributors get the MCP Registry publishing token?**

Someone outside the project normally has no route to the credential a GitHub Actions workflow uses for the preview MCP Registry. Two mistakes open one: a `pull_request_target` publishing workflow that checks out the pull request's head code, and self-hosted runners handling the publish job on a public repository. Absent those, the barrier is GitHub's default treatment of fork pull requests, which are given no secrets and have no ability to push branches.